**How many hosting choices are there for agent tools in Claude Managed Agents, and what separates them?**

There are two, and the dividing line is who runs the sandbox. A sandbox is the isolated workspace, for example a container, in which the agent executes commands and handles files. Claude Managed Agents (beta) selects it through an environment:

- **Cloud environment:** tools and code execute in a sandbox that Anthropic manages. This is the default.
- **Self-hosted sandbox:** tools and code execute on your worker, a program you run on your own infrastructure.

When an agent runs a test suite, then, the processes live either in an Anthropic-managed container or on a host you own. Amazon Bedrock works differently: AWS operates the service, and the built-in tools run in your own AWS account or on your own machine.